Hana's company has its own engineering levels and its own named competencies, and promotion discussions use that vocabulary. She worries that an AI-written review will describe her engineers as generically "junior" or "senior" and that she will have to translate every paragraph into the company's terms.

Claude Cowork avoids this when it is given the organization's review framework as a source. Hana drops the career framework, for example a file like `eng-career-framework.pdf`, into the working folder alongside her review template and team roster, points Cowork at the folder, and asks it to "draft the review in our framework." Cowork reads the framework from there. Every draft then maps to her organization's levels and competencies, with no generic ladder standing in for them.